**Q: As far as I knew, anything with the system role sticks around for the model until the conversation ends. Is there really a self-expiring kind in the Claude API?**

Yes, in beta. It is called a turn-scoped system message. You create one by adding a `role: "system"` entry to `messages` and setting `clear_at: "next_user_message"` on it:

```python
{
    "role": "system",
    "content": "First privately list what you need next; then request every item that doesn't depend on another's result in this one response.",
    "clear_at": "next_user_message",
}
```

The Claude API clears the entry once a later user message exists, and from then on the model doesn't see it. The request needs the beta header `mid-conversation-system-clear-at-2026-08-21`. On Claude Fable 5.1, leave cleared entries in the array untouched, since deleting or rewriting them invalidates the thinking blocks that followed.